Local Falcon's campaign tools for Claude, as named on the plugin's Claude marketplace listing, fall into two groups. Five act on campaigns and two deal with campaign reports:

```
createLocalFalconCampaign
runLocalFalconCampaign
pauseLocalFalconCampaign
resumeLocalFalconCampaign
reactivateLocalFalconCampaign
listLocalFalconCampaignReports
getLocalFalconCampaignReport
```

Campaign management is one of the five areas that the listing says the plugin's 37 tools span. Resume and reactivate appear as two distinct tools.